**Q: `letterSpacing` does nothing, my rectangle corners won't round, and I can't find gradient fills. Is `pptxgenjs` broken?**

These are three known gotchas, all listed in Anthropic's `pptx` skill in the anthropics/skills repository.

For spacing between characters, `pptxgenjs` silently ignores `letterSpacing`. The real option is named `charSpacing`.

Rounded corners depend on the shape type. The `rectRadius` option works only on `ROUNDED_RECTANGLE`, so it has no effect on a plain `RECTANGLE`.

Gradient fills are the one item with no option to find, because the library doesn't support them. The skill's workaround is to use a gradient image as the background instead.